Noor, a technical writer, built a small form inside Claude Code for logging style questions: a text field, a category picker, and a chart. In VS Code the cursor doesn't start in the field, the height she asked for isn't applied, and marking the chart as interactive changes nothing.

The form is part of a Claude Code mod, a plugin whose `ui.render` hook returns a tree of elements, here an `Input`, a `Select`, and an `Svg`. All three symptoms have one cause: the VS Code extension ignores certain props and draws the element as if they had been left out. It ignores `autoFocus` on both `Input` and `Select`, `rows` on an `Input`, and `isInteractive` on an `Svg`.

Noor should design the form so that it works in VS Code without those props, for example by repeating the chart's key numbers in a `Text` element.